Expecting a stack of unsent messages in her mailbox, Lucia, the sole litigator at a software startup, finds her Gmail Drafts folder empty after asking for check-ins to her outside firms.

The cause may be the mail connection. The oc-status skill in the litigation-legal plugin (Anthropic's GitHub repository anthropics/claude-for-legal) tells Claude to create Gmail drafts only if the Gmail MCP is authenticated. The Gmail MCP is an integration server that users configure in their own environment; the plugin does not bundle it. When it is not authenticated, the skill produces markdown drafts only and notes this in the run summary.

Lucia can confirm by reading `_summary.md` in that day's folder under `~/.claude/plugins/config/claude-for-legal/litigation-legal/oc-status/`. The markdown drafts sit in the same folder, ready for her to review and send manually.